A `match` block combines its matchers as a logical AND. In Workload Identity Federation on Claude Platform, the block belongs to a federation rule and determines whether Anthropic accepts an incoming identity provider JWT. The available matchers are `subject_prefix`, `audience`, `claims` and `condition`, and the JWT has to satisfy every one that is populated. Anthropic rejects a `match` block that contains no matchers at all.